Oxylabs Web API, the Claude marketplace plugin from Oxylabs, returns three kinds of output. The first is search results for any country. The second is full web pages converted to clean Markdown, and this covers pages rendered with JavaScript as well. The third is company profiles, which come from the plugin's company lookup capability.